"Why did you get two questions when I only got one?" Two volunteers building an autonomous shift planner for a food bank compare notes after signing in to try Claude Managed Agents, which is in beta. Both typed the same command in the `ant` CLI:

```bash
ant auth login
```

In both cases the browser opened for sign-in. The difference comes from membership. On the first sign-in, the organization choice appears only for someone who belongs to more than one organization. One volunteer also has access through her employer, so she selected an organization and then a workspace. The other belongs to a single organization, so he went straight to choosing a workspace. Nothing went wrong for either of them: the first-time order is organization, where there is more than one, and workspace after that.